**Q: Common Room plugin, compose-outreach skill: what's the workflow, start to finish?**

A: The skill, in the partner-built Common Room plugin in Anthropic's knowledge-work-plugins repository, lays out seven steps for Claude:

1. Look up the target company or contact in Common Room.
2. Search the web for external hooks if Common Room's signals are thin.
3. Read the contact's Spark summary, if one is available.
4. Identify the best hooks, meaning the strongest reasons to reach out.
5. Generate all three formats: an email, a call script and a LinkedIn message.
6. Annotate the choices with notes on the signals used.
7. Enroll the contact in a sequence.

The last step is conditional. It happens only when the seller wants to send, so a drafting request can end at step six.